**Ending generation on content instead of length**

A Claude API response can be stopped by length or by content. Stopping by length uses `max_tokens`, which ends the response once a set number of tokens has been generated, whatever those tokens say. To halt at the moment a particular string shows up in the output, register that string as a stop sequence in `stop_sequences`. Because it reacts to the text and ignores the count, the stop sequence serves as the content-aware counterpart to the token ceiling.